**A conversation about choosing a cap for a multi-thread agent**

Priya and Tom were setting the session budget for an agent on Claude Managed Agents, which is in beta. A budget caps a session's list cost, the total of its consumption at public list rates.

Tom proposed setting `max_list_cost` to the exact amount the team could tolerate. Priya objected that the cap bounds new work and is not an exact stopping point.

"The platform looks at consumed list cost before each model request, never in the middle of one," she said. "A request that gets in under the cap runs to the end. A session capped at `"50"`, which is 50 cents, can pause showing a `list_cost` of `"53"`, and that is expected, not a billing error."

Tom asked how large the excess could be.

"For model spend, at most one model request for each thread. We run four threads, so allow for four requests. The tool calls in those responses still run too, and their web searches and running time add to list cost."

He wondered whether async tools changed this. Priya said that they add a second checkpoint: in those sessions the cap is also checked before each tool call, and new calls don't run once it is reached. Open work can keep adding cost until it ends, including a call that someone allows at the cap.

Tom's last question was whether the company's negotiated discount would make the budget go further. It would not, Priya said. The session pauses when the list-price total reaches the cap, and the amount billed might be lower than the cap.